Claiming work and executing it are separate steps for a webhook-woken, self-hosted Claude Managed Agents worker written in Python. An `async for` loop receives claimed items without blocking, re-claims items leased to a dead worker (`reclaim_older_than_ms=2000`), and ends on an empty queue. Inside the loop, a worker gets five values per item: work ID, environment ID, session ID, environment key and secret. The claiming call is `poller` and the executing call is `handle_item`.

```python
async for work in client.beta.environments.work.poller(
    environment_id=environment_id, environment_key=environment_key,
    block_ms=None, reclaim_older_than_ms=2000, drain=True, auto_stop=False,
):
    await client.beta.environments.work.worker(workdir="/workspace").handle_item(
        work_id=work.id, environment_id=environment_id,
        session_id=work.data.id, environment_key=environment_key,
        work_secret=work.secret,
    )
```